Lena, a backend developer, is writing a Claude Code slash command that asks which authentication method to use, and she needs to know what pieces each question must have.

The plugin-dev plugin's command-development skill shows the parameters of the AskUserQuestion tool. The tool takes a `questions` array. Each question object has a `question` string with the full question, a `header` that is a short label of at most 12 characters, a `multiSelect` boolean, and an `options` array. Every option has a `label` and a `description`:

```typescript
{
  questions: [
    {
      question: "Which authentication method should we use?",
      header: "Auth method",
      multiSelect: false,
      options: [
        { label: "OAuth 2.0", description: "Industry standard, supports multiple providers" },
        { label: "JWT", description: "Stateless, good for APIs" },
        { label: "Session", description: "Traditional, server-side state" }
      ]
    }
  ]
}
```

"Auth method" is 11 characters, so it fits. A header such as "Authentication" would exceed the limit.